**Which model Claude's voice mode starts on**

Claude's voice mode, the spoken way of chatting with Claude, starts on the last model the user used in text chat. Anthropic stated this in the July 23, 2026 beta update that put Claude Opus and Claude Sonnet in voice mode alongside Claude Haiku. The starting model is only the initial choice, since the model picker allows a switch mid-conversation.